# Decision guide: narrowing a workspace rate-limit query

The `anthropic_workspace_rate_limits` data source of the Anthropic Terraform provider lists a workspace's rate-limit entries. Each entry belongs to a rate-limit group, and two optional arguments, `group_type` and `max_items`, narrow the results.

**Which limits do you want to see?** Set `group_type` (String) to filter by group type. Its six accepted values match the six nested attributes under `items.group`.

| If you care about | Set `group_type` to | Nested attribute |
|---|---|---|
| The Message Batches API | "batch" | `batch` |
| The Files API | "files" | `files` |
| A family of models | "model_group" | `model_group` |
| The Skills API | "skills" | `skills` |
| The Token Count API | "token_count" | `token_count` |
| The Messages API web search tool | "web_search" | `web_search` |

**Do you need model names?** Choose "model_group". An entry's `models` attribute lists the model names, aliases included, that its limits apply to, and it is `null` whenever `group.type` is not `"model_group"`. The list covers the models that the workspace has access to, so two workspaces can return different lists.

**Do you need every entry?** Omit `max_items` (Number) or set it to 0, and all items are fetched. Give it a number to set the maximum fetched.

This configuration asks for at most ten model-group entries:

```hcl
variable "workspace_id" {
  type = string
}

data "anthropic_workspace_rate_limits" "models" {
  workspace_id = var.workspace_id
  group_type   = "model_group"
  max_items    = 10
}
```